# Worked example: mapping dashboard requirements to Claude API session webhook types

A team is building a dashboard on the Claude API's beta webhooks and has written three requirements. Each one has to be matched to event data types, the objects that describe individual events.

**Requirement 1: show what happens to each session.** Eight types describe the session itself. The team divides them between two panels.

- Activity panel: `BetaWebhookSessionPendingEventData`, `BetaWebhookSessionRunningEventData`, `BetaWebhookSessionIdledEventData` and `BetaWebhookSessionRequiresActionEventData`, for a session that is pending, running, idled or requiring action.
- History panel: `BetaWebhookSessionCreatedEventData`, `BetaWebhookSessionUpdatedEventData`, `BetaWebhookSessionArchivedEventData` and `BetaWebhookSessionDeletedEventData`, for a session that is created, updated, archived or deleted.

**Requirement 2: show threads separately.** Session threads have three types of their own: `BetaWebhookSessionThreadCreatedEventData`, `BetaWebhookSessionThreadIdledEventData` and `BetaWebhookSessionThreadTerminatedEventData`. A first draft asked for an "archived thread" row, which the team removed because the thread types cover only created, idled and terminated. The draft had also merged `BetaWebhookSessionThreadIdledEventData` with `BetaWebhookSessionIdledEventData`; they are different types and were split again.

**Requirement 3: mark the end of an outcome evaluation.** The match is `BetaWebhookSessionOutcomeEvaluationEndedEventData`. Its shape, with placeholder values, is:

```json
{
  "type": "session.outcome_evaluation_ended",
  "organization_id": "<organization ID>",
  "session_id": "<session ID>",
  "workspace_id": "<workspace ID>",
  "id": "<deprecated resource ID>"
}
```

The dashboard attaches the marker to the row whose key equals `session_id`. It ignores `id`, which is deprecated in favor of the field named for the event's resource.

**Result.** The three requirements use twelve types: eight for sessions, three for threads and one for outcome evaluation.